On Claude Models on Google Cloud (Google managed), interleaved thinking has the status Available in the Messages API for 17 models. They are Claude Fable 5.2, Claude Mythos 5.2, Claude Fable 5.1, Claude Mythos 5.1, Claude Fable 5, Claude Mythos 5, Claude Opus 5.6, Claude Opus 5.5, Claude Opus 5, Claude Opus 4.8, Claude Opus 4.7, Claude Opus 4.6, Claude Sonnet 5.6, Claude Sonnet 5.5, Claude Sonnet 5, Claude Sonnet 4.6 and Claude Haiku 5.5. Interleaved thinking is the reasoning that Claude does after a tool returns and before it makes another call or answers.